A note saying "Per discussion with [name]" does not hold up in SOX control testing unless corroborating documentation backs it, and a verbal confirmation likewise needs corroboration. Documents without dates, generic system reports with no date/time stamps, and material that does not identify who performed or approved the action are rejected as well. Anthropic's finance plugin, in the knowledge-work-plugins repository, groups these five cases as insufficient evidence in its audit-support skill.